Only certain roles can set up an Azure Key Vault key for use with Claude. On Claude Enterprise that person is an Owner or Primary Owner, and on Claude Platform that person is an Organization Admin. Holding the role isn't enough, since three organization-level conditions apply before you start: Anthropic's approval for Access Transparency, an enabled Compliance API, and the customer-managed encryption keys (CMEK) feature switched on for the organization.